**Q: As a parent I'm wary of homework AI. Won't ClassDojo's Homework Helper just do my kid's assignments?**

That is not how ClassDojo describes it. Tom Pryor, Head of Product at ClassDojo, said in Anthropic's case study on ClassDojo's use of Claude that Homework Helper "breaks concepts down in a way that empowers parents to support learning without doing the work for their child." By his account the tool is oriented toward the parent, explaining concepts so that the parent can help. Pryor placed it within a broader point, that Claude helps parents stay connected to and monitor their child's education.